A fix for a breaking change in the Anthropic Terraform provider stays incomplete, if CI missed the break, until `tools/tfcompat` also catches it. `tools/tfcompat` is the tool behind CI's `breaking-changes` job, which compares how the base branch and the pull request's head treat the same configurations and state. Every finding therefore states whether that job caught the break, a rule set by REVIEW.md in anthropics/terraform-provider-anthropic.